Experiments that used to require constant supervision now run by themselves over a weekend at a global trading firm profiled in Anthropic's case study "Frontier intelligence a trading firm can trust." Analyzing code, monitoring training runs and processing results are handled by teams of AI agents, with researchers overseeing them. That arrangement is how the case study describes research at Jane Street.